**`ANTHROPIC_DEFAULT_SONNET_MODEL` set on its own on Agent Platform**

`ANTHROPIC_DEFAULT_SONNET_MODEL` can steer the default model of a Claude Code deployment on Google Cloud's Agent Platform, formerly Vertex AI. When it is set and `ANTHROPIC_DEFAULT_OPUS_MODEL` is not, the steered Sonnet model stays the default. The exception is a deployment where `enforceAvailableModels` is on, the setting that limits startup model checks to what the `availableModels` list permits.

```bash
export ANTHROPIC_DEFAULT_SONNET_MODEL='claude-sonnet-5'
```